**Version pins in the mcp-server-dev plugin**

The mcp-server-dev plugin, published in Anthropic's claude-plugins-official GitHub repository, is a set of three skills for designing and building MCP servers that work with Claude: `build-mcp-server`, `build-mcp-app` and `build-mcpb`. Some statements in these skills hold only for a particular release of a package, tool or specification. The plugin gathers all such statements in one reference file, `versions.md`, which sits under the `build-mcp-server` skill. The file instructs whoever updates the skill to check these claims first. It lists six pins, and each carries the same last-verified date, 2026-03.

A pin can be a package version. The `build-mcp-app` skill, which adds interactive UI widgets such as forms, pickers and confirm dialogs rendered inline in chat, fixes `@modelcontextprotocol/ext-apps` at version 1.2.2 as a CDN pin. The pinned string `@modelcontextprotocol/ext-apps@1.2.2` is stated in `build-mcp-app/SKILL.md` and in `build-mcp-app/references/widget-templates.md`.

A pin can also be a minimum version of a product. The plugin states that the MCP feature called elicitation needs Claude Code 2.1.76 or a later release. That requirement is written at line 15 of `elicitation.md` and at lines 43 and 76 of `build-mcp-server/SKILL.md`.

The third kind is a dated specification. What `auth.md` says about the status of CIMD and DCR, the two auth flows that the plugin's reference files cover, rests on the MCP spec dated 2025-11-25. Those statements appear at lines 20, 24 and 41 of `auth.md`.